# Two engineers plan a run-status dashboard

Mara and Theo are building a dashboard for Claude Managed Agents (beta). It shows workflow runs, the background executions of programs that an agent writes to run many agents.

**Theo:** On page load I'll fetch the session's runs and then subscribe to the stream.

**Mara:** There's no endpoint that lists runs. You derive them from the session's events.

**Theo:** Then I open the stream and read from the beginning?

**Mara:** A fresh connection carries only what's emitted after it opens. For history, list the events with a `types` filter, one entry per event type. In curl that's `types[]`, and in the CLI it's `--type`. Feed each response's `next_page` back as `page` until it's `null` or absent.

**Theo:** Which types?

**Mara:** For state, `workflow_run.created`, `workflow_run.status_running`, `workflow_run.status_idle` and `workflow_run.status_ended`. For the progress bar, `workflow_run.phase_started` and `workflow_run.phase_ended`.

**Theo:** Suppose I find a `created` and nothing else.

**Mara:** No status event means that the run hasn't begun running. Watch one trap as well: after an interrupt, a paused run might still show as running.

**Theo:** Someone archives the session while my tab is open. I'll see the runs close, right?

**Mara:** Not live. An archive that succeeds ends every open run with `{"type": "stopped"}`, yet `workflow_run.status_ended` doesn't come over the stream, and neither does `workflow_run.phase_ended` for a phase that was still open. List the events again and you can read both.

**Theo:** And if they delete it?

**Mara:** After a successful delete, no `workflow_run` event reports that the runs ended. The dashboard shouldn't sit waiting for one.